**When Anthropic ships a new Claude model, I'd guess Lovable tests it first instead of trusting that newer means better. Do they, and what do they check?**

Your guess is right. According to Anthropic's case study, Lovable puts every new Claude release through the same evaluation that it has run from the start. The evaluation measures how often the system hits a wall and produces an app that is broken or isn't what the user asked for. This gate matters because of who uses Lovable: its users often can't read the code themselves, so they are trusting the output to work.